**New to Claude Code hooks here. My WorktreeCreate hook makes a branch for each worktree, and the branches keep piling up after the worktrees are gone. Why?**

Claude Code never deletes a branch that belongs to a worktree made by a hook. The reason is that your `WorktreeCreate` hook hands back just one thing, the directory path, so Claude Code has no knowledge of any branch you created alongside it.

The fix is to mirror the setup in teardown. Configure a `WorktreeRemove` hook, which is the event that runs when Claude Code cleans up a hook-created worktree, and delete the branch there. Whenever `WorktreeCreate` adds a branch, `WorktreeRemove` is responsible for deleting it.